**Better results from Sonnet without a bigger bill**

A team runs hard tasks on Claude Sonnet and wants more from it. If holding total spend level or lowering it comes first, the team lets Sonnet consult an Opus model for strategy. If the largest possible quality gain comes first, Claude Fable 5.2 is the model to consult. Neither outcome is fixed, because it depends on the task, so the team should test on its real workload. The mechanism is the advisor tool, a beta Claude Platform feature in which Sonnet acts as executor and the higher-tier model as advisor.